`web_search` and `web_fetch` can be disabled in the `configs` list of `agent_toolset_20260401`, the built-in toolset, on an `anthropic_beta_agent` resource in the Anthropic Terraform provider (beta):

```hcl
tools = [
  {
    agent_toolset_20260401 = {
      configs = [
        { web_search = { enabled = false } },
        { web_fetch = { enabled = false } },
      ]
    }
  },
]
```

This suits a Claude Managed Agents environment with limited networking and no `allowed_hosts`. The limit covers both web tools, so they would return no search results or pages there.